After a first Python course, a lab technician wants to script a small animated emoji for her research group's Slack. She needs to know the order of operations.

The core workflow of the slack-gif-creator skill, in Anthropic's anthropics/skills repository, has three steps: create a builder, generate frames, then save with optimization. The builder is `GIFBuilder`, imported from `core.gif_builder`, which assembles frames and optimizes them for Slack. Each frame is an image made with PIL, the Python imaging library that the skill uses, and drawn on through `ImageDraw.Draw(frame)`.

```python
from core.gif_builder import GIFBuilder
from PIL import Image, ImageDraw

# 1. Create builder
builder = GIFBuilder(width=128, height=128, fps=10)

# 2. Generate frames
for i in range(12):
    frame = Image.new('RGB', (128, 128), (240, 248, 255))
    draw = ImageDraw.Draw(frame)
    # Draw with PIL primitives
    builder.add_frame(frame)

# 3. Save with optimization
builder.save('output.gif', num_colors=48, optimize_for_emoji=True)
```

Her own drawing code goes inside the loop, before `builder.add_frame(frame)`.